People who want to ask Claude about their meeting notes, transcripts and meeting context can do so by adding a plugin from the Claude Marketplace. That plugin is Granola, whose listing opens with the line "The AI notepad for meetings, now in Claude." The page sits at claude.com/marketplace/plugins/granola and states that transcripts and full meeting history depend on having a Business or Enterprise plan with Granola.